A volunteer coordinator at a food bank wants a small script that creates the weekly video call for drivers, and she wonders whether she can call Zoom's web interface for programs without any login step. She cannot. The authentication-flows guide in the rest-api skill of the partner-built Zoom plugin, kept in Anthropic's knowledge-work-plugins GitHub repository, states that all Zoom REST API requests require OAuth 2.0 authentication. In practice her script first obtains an access token through one of the supported OAuth flows and then sends that token with each API call. The guide covers the supported flows and when to use each one. For full code examples, token storage and production patterns, it points readers to the plugin's zoom-oauth skill, which it calls the complete OAuth implementation guide.